Every month a finance analyst builds a revenue analysis in a spreadsheet, then starts over in a slide program and explains the same numbers again for the leadership meeting. He wonders whether an AI assistant could keep the figures in mind as the job moves from one program to the next.

According to Anthropic's Claude Cowork product guide, Claude can work across Excel, PowerPoint and Word, carrying context from one to the other. The guide gives the result plainly: an analysis and the deck that presents it happen in a single session. For the analyst, the work done in Excel stays available as context when the task turns to the PowerPoint deck. Word is the third application the guide names, so a written document can belong to the same session.